What data leaves a customer's Azure environment is a setup question for agents that run on Claude in Microsoft Foundry hosted on Azure and call external tools. The control for it is the scoping of the MCP connector, the integration through which those external calls are made. Viewers can learn how the scoping governs outgoing data in the webinar "Claude in Microsoft Foundry: Tool Integrations in Practice," which also covers tool search, web search, web fetch, and structured outputs.